**My agent finished its task. Is the transcript gone now?**

*I figured a session in Claude Managed Agents was throwaway: it runs, I get my result, and nothing is left behind. Can I count on that?*

No, finishing the task doesn't remove it. In Claude Managed Agents (beta, header `managed-agents-2026-04-01`), a session is where your agent runs tasks, and it is a stateful resource. Its transcript persists until you delete it. If you want a transcript removed after a run, deletion is a step that you take yourself, so build it into your cleanup. On the related data handling question, Managed Agents is not eligible for zero data retention (ZDR), except for self-hosted Managed Agents under Legacy ZDR.